The side panel of a solar-installer quoting app is meant to display the command Claude is about to run, but it shows only the tool's name. Its developer reads just the opening event of the stream.

On the Claude API, with `"stream": true` and the code execution tool (Claude's sandbox for Bash commands and file operations), a call begins with a `content_block_start` event. That event opens a `server_tool_use` block carrying an `id` and a sub-tool `name` such as `bash_code_execution`. The command text comes afterward, in pieces, through `content_block_delta` events of type `input_json_delta`:

```sse
event: content_block_start
data: {"type": "content_block_start", "index": 1, "content_block": {"type": "server_tool_use", "id": "srvtoolu_xyz789", "name": "bash_code_execution"}}

event: content_block_delta
data: {"type": "content_block_delta", "index": 1, "delta": {"type": "input_json_delta", "partial_json": "{\"command\": \"python analyze.py\"}"}}
```

To fill the panel, the client collects the `partial_json` strings for that block and reads `command` from the assembled JSON.